The Versine plugin for Claude has four contact tools: `add_contact`, `find_contact`, `list_contacts` and `update_contact`. Beyond those, and apart from its payment, request and scheduling tools, it also offers `get_balance`, `get_gifts`, `get_permissions`, `get_status`, `list_activity`, `list_my_actions` and `submit_feedback`. Versine is listed on the Claude marketplace for sending, requesting and splitting money with friends.